**When Claude requests a server tool and one of my tools in parallel, who goes first, and which stop reason do I get?**

Your tool goes first. If one group of parallel calls holds both a server tool (run by Anthropic) and a client tool (run by your code), the Claude API holds off on the server tool and returns immediately. The stop reason is `"tool_use"`, not `"pause_turn"`. Both call blocks are present, but the server tool has no result block because that call is incomplete:

```json
{
  "stop_reason": "tool_use",
  "content": [
    {"type": "server_tool_use", "id": "srvtoolu_01HxbWnMRmbWyMfUtJKC45rA",
     "name": "web_fetch", "input": {"url": "https://example.com/article"}},
    {"type": "tool_use", "id": "toolu_01PjgRJLbXrXEMZwDNYLnBqk",
     "name": "run_command", "input": {"command": "uname -a"}}
  ]
}
```

Under programmatic tool calling, this shape instead means that already-started code is paused.